Noor, a product designer trying out a colleague's weather tools, typed the new entry into the settings file while Claude's desktop app was open. She switched back to the app window and saw nothing new.

Two steps remain after adding a Model Context Protocol (MCP) server to Claude for Desktop: save `claude_desktop_config.json`, then restart Claude for Desktop. An MCP server is a program that offers tools to the app, and each one is listed under the `mcpServers` key of that file with a `command` and `args` for launching it.

If Noor still sees nothing after the restart, the entry itself deserves a look, because the MCP interface elements show up only when at least one server is properly configured. The path to the server has to be absolute, and for a server run with `uv`, the `command` field may need the full path to the `uv` executable.